`sessions.create` stops at one route on Claude Models on Google Cloud (Anthropic managed): `POST /v1/sessions`. This Google Cloud IAM permission does not extend to later writes. Updating the session with `POST /v1/sessions/{session_id}`, sending it events with `POST /v1/sessions/{session_id}/events`, and adding, changing or removing its resources are all authorized by `sessions.update`. Of the three predefined roles, only Admin (`roles/claude.admin`) and User (`roles/claude.user`) hold `sessions.update`.